To compare a company with its rivals in a pitch deck, a slide usually places competitors in the columns of a table and runs two kinds of rows across them. One kind covers features and capabilities, and the other covers revenue, growth and market share where those figures are available. Key observations or notes on positioning accompany the table. This layout is called a competitive landscape slide in `slide-templates.md`, a reference file of the Pitch Agent plugin's pitch-deck skill in Anthropic's anthropics/financial-services repository.